A newsroom editor set an agent to compile headlines on the hour, and he notices that runs begin a few minutes late, by a different amount each time. He suspects a misconfigured schedule.

The schedule is fine. Claude Managed Agents jitters the actual firing of a scheduled deployment, its recurring cron trigger for sessions, in order to spread load. The jitter is up to 15% of the interval between runs, with a minimum of 5 seconds and a maximum of 9 minutes.

For his hourly job, 15% of 60 minutes is 9 minutes, which equals the maximum. A job every 10 minutes can shift by up to 90 seconds, while a daily job stays within the 9-minute maximum. If the digest must be ready for a fixed meeting, he should schedule it with that margin in mind.